**I live in the terminal. Do I have to leave Claude Code to use Claude Design, then paste screenshots back in?**

No on both counts. As Anthropic product designer Nate Parrott described in July 2026, Claude Design works inside Claude Code. You can ask for a design from the session you already have open, either on desktop or in the terminal. There is also a command for creating, editing and syncing design projects:

```
/design
```

Once a design is ready to become software, you hand it to Claude Code. Claude Code then continues from the work you have already done instead of starting over from a screenshot.